**Anthropic's Transparency Hub**

The Transparency Hub is an Anthropic resource that provides further trust and safety information, including for people who use Claude Code. Its address is `https://www.anthropic.com/transparency`, a path on Anthropic's main website. Anthropic lists the Transparency Hub together with the Anthropic Trust Center (`https://trust.anthropic.com`) as the two places to learn more about trust and safety.